**Where codes and set-aside certifications are recorded**

A contractor is identified by NAICS codes and a nonprofit by its NTEE code, with a size standard measured against whichever NAICS code is relevant. An organization may also hold set-aside certifications, namely 8(a), HUBZone, WOSB or EDWOSB, SDVOSB, minority-owned status, or their state and local equivalents. Anthropic's Small Business plugin gathers all of these in one place: the classification part of the organization profile used by its grant-rfp-writer skill.